For Claude to use the skills that a remote MCP (Model Context Protocol) server offers in Claude Desktop, an administrator has to turn on `skillsEnabled` in that server's entry, because it starts off. To have one of a server's own tools run Claude's web search, name that tool in `replacesBuiltinTools.WebSearch`. To control the name shown to users, set `displayName`. All of these fields belong to entries of `managedMcpServers` and were introduced in Claude Desktop v20.24353.0 (2027-01-05).